**`--google-cloud-base-url` and `ANTHROPIC_GOOGLE_CLOUD_BASE_URL`**

`--google-cloud-base-url`, or the variable `ANTHROPIC_GOOGLE_CLOUD_BASE_URL`, overrides the URL that the `ant` CLI (use 1.43.0 or later) calls on Claude Models on Google Cloud (Anthropic managed). Whatever URL is set there receives the Google access token, so a leftover value should be unset. `--base-url` and `ANTHROPIC_BASE_URL` aren't used with this platform.

```bash
unset ANTHROPIC_GOOGLE_CLOUD_BASE_URL
```